**Q: GetMessage blocks, so it should be easier on the CPU in a Zoom Windows SDK app. Right?**

Right. According to the Zoom plugin's Windows message loop guide, `GetMessage` is a blocking call that waits whenever the queue holds no messages, and its CPU usage is rated efficient. The trade-off is flexibility, which the guide rates low for `GetMessage` and high for the non-blocking `PeekMessage`. A main loop built on `GetMessage` in that guide looks like this:

```cpp
MSG msg;
while (GetMessage(&msg, nullptr, 0, 0)) {
    if (msg.message == WM_QUIT) {
        break;
    }
    TranslateMessage(&msg);
    DispatchMessage(&msg);
}
```